# Worked example: reading a refused heartbeat in the Claude API

Suppose a heartbeat for a work item in a Claude API environment (the beta Environments Work endpoints) is refused with HTTP status 412 and the error code `heartbeat_precondition_failed`. This error means that `expected_last_heartbeat` does not match the heartbeat the server has stored, so another worker may hold the lease on the item.

The error's `details` field is a `BetaHeartbeatPreconditionFailedErrorDetails` object. It could look like the following, where the timestamp, the state and the TTL are illustrative values:

```json
{
  "current_state": {
    "last_heartbeat": "2025-01-01T12:00:00Z",
    "lease_extended": false,
    "state": "active",
    "ttl_seconds": 60
  },
  "error_code": "heartbeat_precondition_failed"
}
```

The object carries the `error_code` and a `current_state`, which is a `BetaWorkLeaseState`: the work item's lease as the server holds it. Its four fields read as follows.

- `last_heartbeat` is the RFC 3339 timestamp of the stored heartbeat. It would be null if there had been no heartbeat.
- `lease_extended` is a boolean. In this error it is always false, because a refused heartbeat does not extend the lease.
- `state` is the current state of the work item. The example shows `"active"`; the other possible values are `"queued"`, `"starting"`, `"stopping"` and `"stopped"`, five in all.
- `ttl_seconds` is a number giving the TTL of the lease.

Read together, the example describes an active work item whose stored heartbeat differs from the expected one and whose lease this heartbeat did not extend.